A shell script that drives a long Claude API conversation with cURL cannot send `compaction_control`, and neither can a workflow built on the CLI. Summarizing on the client depends on an SDK `tool_runner` helper: HTTP requests have no counterpart to it, and the CLI does not include one. What these users need is compaction carried out on Anthropic's servers, with no SDK code involved. That feature is server-side compaction, which Anthropic also recommends over SDK compaction generally.